A research coordinator at a clinical trials unit can't use a linked work tool in Claude and asks the administrator to unlock it. He adds that once the legal text is signed, he plans to pull participant health records through it.

The tool is a connector, and his Claude Enterprise organization has the unified HIPAA configuration. An Owner must accept the terms for each connector managed in organization settings before members can use it. For a connector that turned off, the Owner opens Connectors in Organization settings, accepts the terms, and then sets tool permissions again, one connector at a time.

His plan still has to change. Accepting the terms makes the connector usable but doesn't add coverage under the Business Associate Agreement (BAA). Connectors are available but not covered, so protected health information (PHI) must stay out of them.